**Q: Which Skills ship with Claude for Teachers? And can I add one for the way I do report cards?**

Lesson planning and differentiation Skills are already built into Claude for Teachers, Anthropic's free offering for US K-12 educators and districts. You can also customize your own. Claude Skills let you give Claude something to follow in your work, and Anthropic's two examples for teachers are a rubric and your report-card format, so your case is one that it names directly. Anthropic says that once you have customized such a Skill, Claude follows it every time. The free plan for verified US K-12 teachers lists "Skills for teaching workflows" among its features.